Messages API code that disables thinking, forces a tool call or relies on the default effort level needs review when it leaves Claude Opus 4.7, Opus 4.8 or Opus 5 for Claude Opus 5.6. The newer model keeps thinking on at all times, doesn't allow forced tool calls, and defaults to a lower effort. On price, each token is cheaper on Claude Opus 5.6 than on those three models.